A staff-onboarding tool drafts employee handbooks, and its first fix for cut-off drafts was an endless loop asking Claude for more. A code reviewer wanted a ceiling on the number of requests.

This Python pattern for the Claude Messages API supplies one. A `for` loop allows three attempts by default, each request uses `max_tokens=4096`, and the loop breaks once `stop_reason` is anything but `max_tokens`:

```python
def get_complete_response(client, prompt, max_attempts=3):
    messages = [{"role": "user", "content": prompt}]
    full_response = ""

    for _ in range(max_attempts):
        response = client.messages.create(
            model="claude-opus-5-6", messages=messages, max_tokens=4096
        )
        full_response += next(
            (block.text for block in response.content if block.type == "text"), ""
        )
        if response.stop_reason != "max_tokens":
            break
        messages = [
            {"role": "user", "content": prompt},
            {"role": "assistant", "content": full_response},
            {"role": "user", "content": "Please continue from where you left off."},
        ]

    return full_response
```

The caller receives the concatenated text. Requests that enable Resumable Messages (beta) can lose text this way and should resume the turn instead.